Omar runs a small marketing agency and keeps discovering problems late: a client who never paid, a prospect nobody called back, a sale whose expected closing date quietly passed.

The business-pulse skill in Anthropic's Small Business plugin includes a risks scan for these cases. Claude runs it alongside the metric pulls and does not wait for them to finish first. From the ledger's invoices or aged receivables, it flags unpaid amounts more than 30 days past due. From HubSpot, it flags stalled deals, which are open with no activity for 7+ days, and slipped deals, which are open with a `closedate` in the past. From Gmail or Microsoft 365, it flags urgent mail threads that are `is:important` or contain escalation keywords.